**The `"mcp[cli]<2"` version pin**

`"mcp[cli]<2"` is the requirement string that installs the MCP Python SDK while keeping it below version 2. With uv:

```bash
uv add "mcp[cli]<2"
```

With pip:

```bash
pip install "mcp[cli]<2"
```

The pin matters for code that contains `from mcp.server.fastmcp import FastMCP`. That import is from version 1 of the SDK and fails on version 2, which renamed `FastMCP`.